The `organization_id` query parameter on Download Plugin Version Archive, in Anthropic's Plugins API for Claude Enterprise organizations, is restricted by key type. Only a `read:org_audit` or `read:compliance_org_data` key created for all of a parent's linked organizations may name a child organization. Any other key may pass only its own organization's ID, and a different organization returns a 404. A key that has no organization of its own must always pass `organization_id`.